To see whether a new Google Cloud Storage bucket works, a developer at a karaoke-app studio writes a probe that uploads a dummy file with her own credentials. It succeeds, but it says nothing about Anthropic's view of the setup.

Customer-owned storage, part of Enterprise Frontier Safeguards (beta), has its own check. Ten minutes after the Terraform apply, she can activate the External Storage, Anthropic's record of the bucket. The Admin API request has no body. In Python:

```python
client = anthropic.Anthropic()

storage = client.beta.organization.external_storage.activate(
    "estrg_01SDCCSbTxrXDpWc1phhtcfK"
)

print(f"status: {storage.status.type}")
```

The status becomes `available` if every check passes. Clicking **Test setup** in the Claude Console sends the same request, so either route will do. She should also keep dummy files out of the folder named after her Anthropic organization ID.